An engineer on an IT help-desk bot likes strict failures and wants production to reject any request whose history was altered. The bot calls the Claude API with Claude Mythos 5.1, and one known problem is still open: old tool results are trimmed on later requests. Its cost has been measured, but the fix has not shipped.

The strict option is `"error"`, a value of the preserved-thinking setting `prefix_mismatch_behavior`. Preserved thinking requires replayed `thinking` blocks to match the conversation before them, and trimming old tool results breaks that match. `"error"` should never be used in production while a measured-but-unfixed cause remains, since the known edit would make real requests fail, and a stale block fails again on each later request that replays it. Until the trimming is fixed, production uses `"drop_block"` as a stopgap and `"error"` runs in CI.